**Region option cheat sheet for Anthropic's Bedrock clients**

*Polyglot repo: Python, TypeScript, Ruby, Rust. Is the region setting spelled the same in all four?*

The spelling differs by SDK. To point each Amazon Bedrock client at `us-west-2` explicitly:

```python
client = AnthropicBedrock(aws_region="us-west-2")
```

```typescript
const client = new AnthropicBedrock({ awsRegion: "us-west-2" });
```

```ruby
client = Anthropic::BedrockClient.new(aws_region: "us-west-2")
```

```rust
let client = bedrock::ClientBuilder::from_env()
    .region("us-west-2")
    .default_header("anthropic-version", "bedrock-2023-05-31")
    .build()?;
```

Python and Ruby share `aws_region`, TypeScript uses camel-case `awsRegion`, and Rust has a `.region(...)` builder method. The Rust header line is required for Claude models numbered 4.6 or lower. If the model ID carries a regional prefix such as `us.`, choose a region that the prefix covers.